**Q: Do I need to add `package.json` and my lock file to `sparsePaths`? Also, my root `.claude/rules/` vanished inside the worktree.**

Leave the files out. Claude Code's `worktree.sparsePaths`, which limits what gets checked out in a git worktree, accepts directories and not individual files. Files at the repository root, such as `package.json`, `tsconfig.base.json`, and lock files, are always checked out anyway.

Root-level directories are treated differently: they appear only if you list them. That explains the missing rules. Add `.claude` so the repository root's `.claude/settings.json` and `.claude/rules/` are available in the worktree:

```json
{
  "worktree": {
    "sparsePaths": [
      ".claude",
      "packages/api"
    ]
  }
}
```